**`CLAUDE_CODE_SUBAGENT_MODEL_FORCE`**

`CLAUDE_CODE_SUBAGENT_MODEL_FORCE` is an environment variable added in Claude Code 2.1.257. It applies the model given in `CLAUDE_CODE_SUBAGENT_MODEL`, or the main model, to every subagent. Two kinds of model override are ignored while it is in effect: per-spawn overrides, given when a subagent is started, and overrides written in an agent definition.